The executive misconduct sources checklist, a template in the internal-investigation skill of the employment-legal plugin in Anthropic's claude-for-legal repository, begins with the subject interview. It continues with board and compensation committee records (resolutions, minutes, approvals), the employment agreement and any amendments, equity records (grants, exercises, vesting), and expense reports with approval records. Later items are email and messaging review of the subject and relevant counterparties, conflict of interest disclosures or their absence, outside business activity records, witness interviews of direct reports, peers and board members, and prior complaints or concerns raised about the subject.